A migration with strict invariants may give each of its requirements a falsifiable check. "this diff is empty" is an example of a static check, and "run X with the flag on, observe Y stays flat" is a dynamic one. On such a project's status page, must-haves can be separated from nice-to-haves under the heading "Requirements", which replaces "Success criteria". The project-artifact skill in anthropics/claude-plugins-official offers this as an optional choice for heavyweight projects.